# How to fetch one Claude Tag Bundle Target with curl

This procedure reads a single Bundle Target, meaning one Bundle attached to one Slack channel or workspace, through the beta Get Bundle Target endpoint for Claude Tag in the Claude API.

**1. Have the Bundle's identifier ready.** It is a string that starts with `capp_`, and it fills the `bundle_id` position of the URL. Store it in `BUNDLE_ID`.

**2. Get the Bundle Target's identifier.** Two other endpoints hand out this `btgt_` value: Attach Bundle returns it, and List Bundle Targets returns it too. Store it in `TARGET_ID`.

**3. Send the request.** The API key travels in the `Authorization` header as a Bearer token.

```bash
curl https://api.anthropic.com/v1/organizations/claude_tag/bundles/$BUNDLE_ID/targets/$TARGET_ID \
    -H 'anthropic-version: 2026-10-21' \
    -H 'anthropic-beta: experimental-claude-tag-2026-10-21' \
    -H "Authorization: Bearer $ANTHROPIC_API_KEY"
```

The endpoint treats the two Anthropic headers as optional. `anthropic-version` is a string, here `2026-10-21`. `anthropic-beta` is an array of AnthropicBeta values, and this call sends one of them, `experimental-claude-tag-2026-10-21`.

**4. Read the result.** For a Bundle attached to a Slack channel, an example 200 response looks like this, with placeholder values in `id` and `slack_channel_id`:

```json
{
  "id": "id",
  "created_at": "2019-12-27T18:11:19.117Z",
  "slack_channel_id": "slack_channel_id",
  "type": "slack_channel"
}
```

The `type` value `"slack_channel"` marks this as a channel target, and `created_at` holds a timestamp.